**Q: I'd love to see what the three verdicts look like in practice. Does product-legal's is-this-a-problem skill give examples?**

It does. The skill, in Anthropic's claude-for-legal repository, includes sample replies for each verdict. Adding an analytics event gets ✅ Fine as long as existing privacy policy categories cover it. New data collection gets ⚠️ Needs a PIA (privacy impact assessment), which the sample says usually takes a day. The 🛑 Hold sample reads:

```
🛑 Hold — "train on customer data" triggers a bunch of things. What did the
customer agreement say about data use? Let's pull it before anyone promises
this to the customer.
```

In that sample, the customer agreement's data-use terms are pulled first, before anyone makes the customer a promise.